Care-gap detection, adverse-event surveillance, trial-eligibility screening, assembling evidence for prior authorization and registry abstraction all sit on a common step, according to Anthropic's documentation: extracting structured variables from clinical notes. In the Claude for Healthcare plugin (GitHub repository anthropics/healthcare), that step is the clinical-note-extract skill, which its README presents as the primitive these uses are built on. The plugin is experimental and is not a medical device.